# Specification for a policy lint rule: workspace ARN on an account-scoped action

**Purpose.** This rule inspects IAM policies for Claude Platform on AWS and flags statements that pair an account-scoped `aws-external-anthropic` action with a workspace ARN. An account-scoped action applies at the account level and needs `Resource: "*"`.

**Example that triggers the rule:**

```json
{
  "Effect": "Allow",
  "Action": "aws-external-anthropic:ListComplianceActivities",
  "Resource": "arn:aws:aws-external-anthropic:{region}:{account-id}:workspace/{workspace-id}"
}
```

**Messages by action group:**

- *`ListComplianceActivities`.* "The workspace ARN has no effect. This action reads the Compliance API Activity Feed at `GET /v1/compliance/activities`, an organization-wide audit log that includes access transparency events. After you fix the resource, the route still returns an error until the Compliance API is set up for your organization."
- *`RegisterKey`, `GetKey`, `ListKeys`, `UpdateKey`, `DisableKey`.* "External key actions, which manage customer-managed encryption key registrations, ignore a workspace ARN. An individual key is selected in the request path: `{id}` in `/v1/organizations/external_keys/{id}` is the URL-encoded KMS key ARN."
- *Actions containing `AccountComplianceReview`.* "The four Safety Cases actions, used to review messages flagged by automated safety monitoring, cannot be limited to one workspace or one region."

**Automatic fix.** For the first two groups, the tool may suggest `Resource: "*"`. For the Safety Cases group it should stop and ask a person, because the author probably expected a narrower grant. The working form reaches the whole organization, so it suits only principals trusted with all of the organization's Safety Cases and flagged messages.